**Is there any way to see whether people actually use my plugin?**

*Hi all! My plugin got published in the Claude directory and I'm thrilled, but I feel blind. I don't know if anyone installed it, or if it even loads properly for them. Is there a dashboard?*

There is. Every published plugin's page in the Claude directory developer portal, at claude.ai/directory/manage, has a **Usage** tab. It tells you how many accounts install and use the plugin, which version those accounts are on, and whether the plugin loads and its MCP servers respond without errors. Access follows submission rights: the portal is open to the people who can submit to the directory. Until usage is recorded for your plugin, the tab is marked **Preview** and shows sample numbers.